A print shop's manager has one question after a leak: could the person who copied the credential see what employees asked Claude about job quotes? The shop's quoting MCP servers sit behind an MCP tunnel in Claude Enterprise, and an Owner revoked the credential a minute ago.

What leaked was a connect token, the token a cluster or host uses to connect to Anthropic. Taking a request and reading it are different things. While the revoked token's connections stay open, its holder can take requests meant for the shop's servers, and those requests can fail. With only the token, the holder can't read them. The connections end within about 5 minutes, or within 1 hour during an outage of Anthropic's token check.

That answer covers the token alone. If stored keys, a host or an Owner's account could also be exposed, check when to respond to a compromised tunnel.